**Why didn't a long-context model solve OffDeal's problem?**

It did for a while. Before switching to Claude, the investment bank OffDeal used a long-context model from another provider and packed the full context into each call. The team chose this over RAG (retrieval-augmented generation, which fetches selected pieces of information for the model) in order to preserve accuracy. The approach worked until the team hit the million-token limit, and at that point API calls simply failed. Anthropic's case study notes that a single OffDeal deal can involve more than a hundred million tokens of relevant information, far above that one-million-token ceiling.